An alert for "sessions stuck starting up" keeps waking Nadia, but when she investigates, someone has merely opened an old paused Claude Code session and not typed anything.

Her alert watches `claude_code_self_hosted_runner_initializing_sessions`, a Prometheus series from the Claude Code self-hosted runner, which executes cloud sessions on your hosts (self-hosted environments are in public beta on Team and Enterprise plans). It counts sessions in the init phase, from assignment until the init event from the session's child process.

A companion series explains her false alarms. `claude_code_self_hosted_runner_ready_idle_sessions` counts the sessions within that initializing figure that have loaded with nothing to run, such as a paused session opened without a message. It needs v2.1.337 or later on both the runner and the child. Nadia subtracts it:

```
claude_code_self_hosted_runner_initializing_sessions - claude_code_self_hosted_runner_ready_idle_sessions
```